OnChainDiligence, infrastructure for autonomous-agent payments listed in the Claude marketplace, gives agents and developers three capabilities. They can inspect a proposed payment against policy that the caller supplies, retrieve signed receipts, and independently verify receipt evidence. The listing also sets limits on its role: OnChainDiligence does not custody funds, does not hold signing keys, and does not execute payments.